An engineering manager at a logistics startup has watched her team's Claude API bill climb as their agent gained users. Generic advice about trimming tokens hasn't helped, and she wants to see savings worked out on something that resembles a real business workflow.

The Claude Cookbook guide "Cost Optimization on the Claude API", published August 9, 2026, fits that need. Its exercise is anchored in a claims adjuster agent for Acme Insurance, a fictional auto-insurance company, and the use case is meant to embody what Anthropic's Applied AI team might face in the field. The Python notebook applies cost levers such as prompt caching and the Batch API one at a time, with `claude-opus-5` as its default model.

Running the notebook top to bottom costs about $40 in API credits, so the guide recommends running cells live only when experimenting with the inputs.